**The `/run/cma-server/extension-files/` mount**

`/run/cma-server/extension-files/` is where the server Helm chart for self-hosted Claude Managed Agents mounts each key of the Secret named in `server.extensionFiles.secretName`, one file per key. It is how the server receives the secret ID for a HashiCorp Vault `approle` login. Put the secret ID in a Secret in the server's namespace, name that Secret in the chart value, and point `approle.secret_id_file` at the mounted path. For a key named `secret-id`:

```yaml
approle:
  role_id: <role-id>
  secret_id_file: /run/cma-server/extension-files/secret-id
```